After changing which add-ons a Claude Tag setup carries, Nadia, a platform engineer at a retailer, wants her deployment log to show the resulting list. Her first draft simply printed whatever the script had sent.

The response gives her something better to record. Update Bundle Plugins (`POST /v1/organizations/claude_tag/bundles/{bundle_id}/plugins`), a beta Claude Tag method of the Claude API, returns a `BetaClaudeTagBundlePlugins` object describing the Plugins the Bundle holds. A 200 response looks like this:

```json
{
  "bundle_id": "capp_011CZkZjLP1cWxj5EtMmdgbq",
  "plugin_ids": [
    "plugin_01JyHfbRkZvD1gW7oTqXc3Ne"
  ],
  "type": "bundle_plugins"
}
```

Here `bundle_id` names the Bundle, `plugin_ids` lists what it holds, and `type` has the value `bundle_plugins`. Nadia logs `bundle_id` and `plugin_ids` from the response, so the log reflects the API's answer.